After his firm merged with another, an advisor has client portfolios spread across two systems and is unsure which one a private-funds brief will draw the rest of the household from. The alts-brief skill in Anthropic's Claude for Financial Advisors plugin handles the two books differently. The alts book is a defined route: every alts read goes out. The liquid book and IPS target become a question when Claude's tool search finds tools for more than one of Orion Connect, Envestnet and Addepar, since each could answer. The order is then fixed. First, the alts reads identify the household, and any `IDENTITY MISMATCH` is settled. Next, Claude asks the advisor once which platform is the book of record for the liquid book and IPS target. Last, it dispatches the Step 2 read to that platform only.